**Q: My `deny` statement in `access_policies` matches on `mip_label_name`, but a labeled file saved from Office for Mac got straight past it in Claude for Excel. Why?**

Office for the web, Office for Mac, and SharePoint can save only the sensitivity label's ID in a file. A `deny` statement that compares a label's name to a value does not block such a file. In the Claude for M365 add-ins, `access_policies` statements (the key for document-scoped feature control) should identify labels with `mip_label_guid`, not `mip_label_name`.

Watch for sublabels when you switch. A label ID matches that one label only, so a parent label's ID does not cover the sublabels beneath it. List the ID of each sublabel that you want the statement to cover.